**While reviewing a teammate's config I found both `claude-haiku-4-5` and `claude-haiku-4-5-20251001`. Is one of them a typo?**

Both are valid identifiers for Claude Haiku 4.5 on the Claude API. `claude-haiku-4-5` is the alias, the short undated name, and `claude-haiku-4-5-20251001` is the full ID, which carries a date suffix. The alias is the recommended one, so if you want a single string across the config, standardize on `claude-haiku-4-5`. Claude Haiku 4.5 has Active status. While you're in that config, check any length settings against the model's limits: Claude Haiku 4.5 has a 200K-token context window and produces at most 64K output tokens.